# Worked example: calling the National Weather Service from a TypeScript MCP server

**Goal.** Write the top of `src/index.ts` for a Model Context Protocol (MCP) weather server, up to the function that fetches data. The example follows the MCP TypeScript quickstart and needs TypeScript MCP SDK 2.0.0 or higher.

**Step 1: imports and constants.** The file brings in `McpServer`, `serveStdio` and the schema library zod. It then fixes the base address of the National Weather Service (NWS) API, which supplies the data, and a user agent string.

```typescript
import { McpServer } from "@modelcontextprotocol/server";
import { serveStdio } from "@modelcontextprotocol/server/stdio";
import * as z from "zod/v4";

const NWS_API_BASE = "https://api.weather.gov";
const USER_AGENT = "weather-app/1.0";
```

**Step 2: a generic request helper.** The type parameter `T` names the expected response shape. Each request sends a `User-Agent` header and asks for `application/geo+json`.

```typescript
async function makeNWSRequest<T>(url: string): Promise<T | null> {
  const headers = {
    "User-Agent": USER_AGENT,
    Accept: "application/geo+json",
  };

  try {
    const response = await fetch(url, {
      headers,
      signal: AbortSignal.timeout(30_000),
    });
    if (!response.ok) {
      throw new Error(`HTTP error! status: ${response.status}`);
    }
    return (await response.json()) as T;
  } catch (error) {
    console.error("Error making NWS request:", error);
    return null;
  }
}
```

**Step 3: trace the outcomes.** When `response.ok` is true, the JSON body is parsed, cast to `T` and returned. When it is false, the helper throws an error containing the status, catches it, logs it and resolves to `null`. Any other failure inside the `try` ends in the same `catch` block. That block logs with `console.error`, which writes to stderr and is safe for a server that communicates over standard input and output (STDIO).